**Is Claude's memory on by default?**

*On my personal Pro account, Claude has memory and I never enabled it. On my work account, which is a Team plan, I don't seem to have it. Why the difference?*

The default depends on the plan. For Free, Pro, Max and Ultra plans, Claude's memory is on by default on the web, in Claude Desktop and in Claude Mobile, which explains your Pro account. On Team and Enterprise plans, owners control whether memory is available, so on your work account it depends on what an owner has decided. An owner of your Team plan is the person to ask about it.